**I assumed the NIH/FDA protocol template in Anthropic's healthcare repository makes you use its flow diagram for the study schema, as is. Correct?**

No. The template, `FDA-Clinical-Protocol-Template.md` in the `clinical-trial-protocol` skill, offers three example formats for Section 1.2 Schema, the overview diagram of the study: a flow diagram, a process diagram and a timeline diagram. Each names a randomized controlled trial as its example case. One may suit your study better than another, depending on its nature. Whichever you pick is only a guide and will need to be customized for the protocol. You revise it with study-specific information and adapt it to your design, for example by changing the method of assignment to study group, adding study arms or adding visits.